**Why would refusal recovery give up with an error when dropping the token would probably get the user an answer? Feels wrong to me.**

Because server tools already ran. Fallback credit, a Claude Platform beta (header `fallback-credit-2026-07-01`), bills a retry on another model at cache read prices when the retry sends the refusal's token. Recovery normally ends with a tokenless retry, but that request would run the tools again. So when the refused content holds a `server_tool_use` or `mcp_tool_use` block, only the token-bearing retries are tried. If the last one gets a 400 error, the error reaches your application, which can show the cost or ask before running the tools a second time. In Python:

```python
types = {block.type for block in response.content}
if types.isdisjoint({"server_tool_use", "mcp_tool_use"}):
    attempts.append((messages, None))  # retry with no token
```